Zero data retention (ZDR) does not cover Claude Managed Agents, which is in beta and is marked not eligible. A single exception exists: self-hosted Managed Agents under Legacy ZDR. Sessions in Managed Agents are stateful resources, and the transcript of a session persists until you delete it. Removing a transcript is therefore an action that the developer takes.